When your SMTP server's certificate is issued by your own certificate authority, self-hosted Claude Managed Agents on Kubernetes receives that authority's certificate through a ConfigMap. With none configured yet, build one from `ca.pem`:

```bash
kubectl -n cma-server create configmap cma-trusted-ca --from-file=ca.pem
```

Point the deployment to `cma-trusted-ca`, then restart the server. A ConfigMap that is already configured may serve other connections, so extend its `ca.pem` with the certificate and restart. The value that shows which case applies, and that takes the new name, is `server.trustedCA.configMapName`.